**I'm fairly new to Azure and just got Claude running through Microsoft Foundry. Where do I see how slow my calls are, what failed, and what it's all costing?**

Standard Azure tools cover monitoring and logging for Claude in Microsoft Foundry. Three of them map to your questions:

- **Azure Monitor** tracks API usage, latency and error rates, so start there for slow or failing calls.
- **Azure Log Analytics** lets you query and analyze request/response logs when you need to dig into specific traffic.
- **Cost Management** monitors and forecasts the costs associated with your Claude usage.

The logging services are configured inside your own Azure subscription.